**Sample documents for the per-document agents**

One agent per document requires the documents to stay separate after loading. The Claude Cookbook's multi-document agents notebook, a Python LlamaIndex recipe from March 2, 2024, uses the Wikipedia pages of Toronto, Seattle, Chicago, Boston and Houston as its collection. It fetches them from the Wikipedia API and writes one text file per city under the pattern `data/{title}.txt`. Each file then gets its own entry in a dictionary named `city_docs`, filled by calling `SimpleDirectoryReader(input_files=[f"data/{wiki_title}.txt"]).load_data()` once per city.